**I keep describing the same helper role to Claude Code over and over, and I'd like that helper limited in what it can do. Which feature fits?**

Custom subagents fit both needs. In Claude Code, a subagent is a delegated worker inside one session that carries out a side task in its own context and returns a summary to your conversation. Creating a custom subagent lets you define a reusable specialist, so the role is set up once and used again. You also control which tools that specialist can use, which is how you limit it.

To create one, ask Claude, or edit the files in `.claude/agents/` or `~/.claude/agents/`.